A genealogy site's research agent searches scanned parish records, which is slow, and asks members to confirm before ordering paid copies. Testers notice that searches keep grinding on and confirmation pop-ups linger after they are no longer wanted.

The site uses the reference custom tool loop for Claude Managed Agents in TypeScript. The developer supplies two functions: `callTool`, which runs a custom tool and returns its text, and `approvedByUser`, which asks a person whether a paused call may proceed. In the simpler streaming example both take only a name and an input. The reference loop passes a third argument, an `AbortSignal`:

```typescript
const approved = await approvedByUser(call.name, call.input, signal);
text = await callTool(call.name, call.input, signal);
```

Both functions should stop when the signal aborts. The site's versions ignored it. The record search should end its work on abort, and the approval function should take down its pop-up.